**Q: Does `/claim-chart` in the litigation-legal plugin say anything about reusing discovery documents outside England & Wales? I practice in the US.**

Yes. The skill, part of Anthropic's anthropics/claude-for-legal repository, describes the England & Wales rule that limits disclosed documents to the proceedings in which they were disclosed, then addresses other places. For the US, it says protective orders and Rule 26(c) may impose similar restrictions on documents obtained in discovery, and its instruction is to check the order. For other jurisdictions, it says similar restrictions commonly apply and that the local rule should be checked.